**Q: I heard some data and asset management firms have Claude plugins of their own, separate from the Claude for Financial Advisors plugin. Is that correct?**

A: Yes. The Claude for Financial Advisors plugin bundles advisor skills and connectors into a single install, and some partners also offer their own plugins. When Anthropic announced Claude for Financial Advisors, BlackRock was launching a plugin for Advisor Center. It was joining plugins from S&P Global and LSEG, which already existed at that point. BlackRock therefore appears in two places: it is among the partners that the Claude for Financial Advisors plugin works with, and it was launching its own Advisor Center plugin as well.